**Why an Admin API key cannot list federation issuers**

An Admin API key is the wrong credential for listing an organization's federation issuers on the Claude API. What the call needs instead is an OAuth access token scoped to `org:admin`. Running `ant auth login --scope org:admin` provides such a token, and a workload identity federation rule is the other way to obtain one. This requirement applies to the beta endpoint `GET /v1/organizations/federation_issuers`, called List Federation Issuers.